Max output for Claude Opus 4.5 is 64K tokens, a figure that describes the synchronous Messages API. A higher ceiling of 300k output tokens exists in beta on the Message Batches API, enabled with the `output-300k-2026-03-24` header, but Claude Opus 4.5 is not one of the supported models. The header covers:

- Claude Opus 5.5, Opus 5, Opus 4.8, Opus 4.7 and Opus 4.6
- Claude Sonnet 5.5, Sonnet 5 and Sonnet 4.6
- Claude Haiku 5.5